**My company's policy turns off `/feedback` in Claude Code. I remember the message saying to contact an org admin, so is that still where it sends me?**

Not since Claude Code 2.1.302 (October 16, 2026). That release changed the message shown when an organization's policy turns off `/feedback`. It began pointing to GitHub issues, where the earlier wording pointed to an organization admin.

What changed was the text of the message, which appears in this specific case of `/feedback` being disabled by your organization's policy. If you still see the reference to an admin, run `claude --version` and check whether you are on a release before 2.1.302.